**One unreadable set of tags fails the full request**

A page of 100 cloud sessions from `GET /v1/compliance/apps/sessions/remote` can fail because of a single entry. When the Claude Compliance API, available to Claude Enterprise organizations, is unable to read the user-set `tags` of just one session, it doesn't return the other 99; the whole call errors. The transcript endpoint, `GET /v1/compliance/apps/sessions/remote/{session_id}/messages`, also returns tags and follows the same rule. Build retries with backoff into your client for this case, which arrives as a 503 error.